**Q: What arguments does the streaming tool runner constructor take in Claude's Go SDK? Do I need a different params struct?**

No new struct is needed. `client.Beta.Messages.NewToolRunnerStreaming` has the same argument shape as the non-streaming `NewToolRunner`. The first argument is a `[]anthropic.BetaTool` slice with your tools. The second is an `anthropic.BetaToolRunnerParams`, which wraps `BetaMessageNewParams` carrying `Model`, `MaxTokens` and `Messages`.

```go
runner := client.Beta.Messages.NewToolRunnerStreaming(
	[]anthropic.BetaTool{calculateSum},
	anthropic.BetaToolRunnerParams{
		BetaMessageNewParams: anthropic.BetaMessageNewParams{
			Model:     anthropic.ModelClaudeOpus5_6,
			MaxTokens: 1024,
			Messages: []anthropic.BetaMessageParam{
				anthropic.NewBetaUserMessage(anthropic.NewBetaTextBlock("What is 15 + 27?")),
			},
		},
	},
)
```

`calculateSum` is a tool defined earlier in your program. You consume this runner by iterating `runner.AllStreaming(ctx)`. The tool runner, which executes tools for Claude and manages the conversation, is in beta.